Two events in a Claude organization can carry an identical timestamp, and they still come back in a determined sequence. The primary sort is by recency, so the most recent event leads and older ones follow. Equal `created_at` values are then resolved by activity ID. This is the ordering rule for activities returned by the Compliance API's Activity Feed.